An invoice-processing app has one agent run write `totals.csv`, then starts a second run with the same setup to read it. The file is missing, and the developer wonders whether the setup expired in between.

Nothing expired. In Claude Managed Agents (beta), an environment is the sandbox configuration, and it persists until it is archived or deleted. Each session gets its own sandbox instance, a fresh Linux container, even when several sessions reference the same environment. Sessions do not share filesystem state. In the Python SDK:

```python
first = client.beta.sessions.create(
    agent=agent.id,
    environment_id=environment.id,
)
second = client.beta.sessions.create(
    agent=agent.id,
    environment_id=environment.id,
)
```

Both sessions use one cloud environment, yet `second` cannot see files that `first` wrote. The developer can keep reusing the environment ID, but should not treat it as shared storage between sessions.